When Claude reads an instruction differently from how its author meant it, the prompt writer needs a way to narrow the gap between intent and interpretation. Adding examples to the prompt is a technique that helps here, since examples lower the chance that instructions are misread. This guidance comes from the Claude documentation used in the July 2, 2024 Claude Cookbook guide on retrieval augmented generation (RAG), where it was the reference answer to one of 100 evaluation questions.